**Q: Anthropic publishes quality results for these tradeoffs. Isn't that enough to apply a model downgrade in a Claude API cost pass with no eval of our own?**

No. Published results give direction and rough size, and they are not guarantees for your project. In a Claude API cost-optimization pass, a tradeoff lever (budgets, effort, model choice, multi-model architectures) that still needs an eval is not applied.

It is handled like any lever whose measurement runs the user did not approve: it stays a proposal. The published numbers still have a job, because the proposal must carry two things, its expected savings and its published quality cost. A reader can then see both sides of the exchange before deciding. The report's closing part lists the eval as a prerequisite for going further.